# The storefront MCP server in commerce-agents: structure and scope

Anthropic's `anthropics/commerce-agents` repository includes a shopping agent that can run as an Anthropic-hosted agent on the Managed Agents API (beta), where the platform runs the loop and holds the session. That hosted agent reaches commerce data by calling an MCP (Model Context Protocol) server. The reference one is storefront-mcp-server, found at `shopping-agent/managed-agents/storefront-mcp-server/`. It exposes the storefront tools over a `StorefrontBackend`, the object that stands between the server and your own systems. By default it serves the mock storefront from the retail example.

A request passes through four stages. The hosted agent speaks MCP over streamable HTTP to `storefront_mcp_server.py`; that script calls the `StorefrontBackend`; and the backend talks to your systems.

Tool calls are executed by `shopping_agent.executor`. The server uses one executor per connection, and so each connection has one provenance record, which is the record that certain read tools add to and that the cart write tools are gated on. Every tool is listed under the registry's description and input schema. As a result, the hosted agent sees the same tool contract as the repository's other two paths.

Two kinds of tool are absent from this server. Presentation tools are declared as custom tools in the agent's manifest and are executed by the host application, so none are served over MCP here. There is also no `load_skill` tool, because the Managed Agents platform loads skills itself.